"Hook times out" is one of the common issues listed in the scripts README of the hook-development skill, part of the plugin-dev toolkit for building Claude Code plugins. The README suggests three responses when a Claude Code hook hits this problem: reduce the timeout in the `hooks.json` configuration file, optimize the performance of the hook script, and remove long-running operations.